**Ledger Reconciliation and Cost Basis Roll Forward compared**

Two TRES Finance XLSX exports both contain tabs named `Summary` and `Inventory Reconciliation`. The tres-report-analyzer skill in the TRES Finance plugin for Claude Code separates them by their remaining tabs and assigns them overlapping sets of checks.

| | Ledger Reconciliation | Cost Basis Roll Forward |
|---|---|---|
| Shared tabs | `Summary`, `Inventory Reconciliation` | `Summary`, `Inventory Reconciliation` |
| Other tabs | `Running Token Reconciliation`, `Running Fiat Reconciliation`, `Historical Token Reconciliation`, `Historical Fiat Reconciliation`, `Roll Forward Reconciliation` | `raw_data` with Cost Basis columns, about 29 columns |
| Report family | Reconciliation | Reconciliation and cost basis |

Both reports belong to the reconciliation family, along with Asset Roll Forward. For that family the skill has Claude count passes against failures in the check columns, find the assets or wallets with the largest discrepancies, total the slippage or gap amount, and look for patterns in which the same wallet, asset or platform keeps appearing.

Cost Basis Roll Forward is also listed in the cost basis family, next to Cost Basis Stack and Cost Basis Inventory. The checks there are the total cost basis and unrealized gains, the lots carrying the largest unrealized losses (which the skill calls tax-loss harvesting candidates), the age of lots, including whether any are very old, and impairment amounts if applicable. Ledger Reconciliation does not appear in that second list.

These lists are the skill's general pattern. Its detailed checklist for each report type is in `references/analysis-playbook.md`.